Moving from Claude Opus 5.5 to Claude Opus 5.6 keeps the same prices, and thinking and tool choice settings carry over, yet the prompts still need a review. That review is expected from every starting model, whether Opus or Claude Sonnet 5 or later. For guidance on which prompt changes to make, Anthropic points developers to the page titled "Prompting Claude Opus 5.6."